Missing `state` and `iss` checks on the sign-in callback, or an ID token accepted with no signature check, can result from one change in a Sign in with Claude integration: replacing an authentication library's token request with custom code. After that replacement, the library might bypass what the beta sign-in flow calls Step 2 (callback checks) and Step 4 (ID token validation). Performing both sets of checks then becomes the job of your application.